The finance lead at a microblogging startup asks an engineer what screening posts with Claude will cost. The engineer knows post counts and character lengths, but pricing is quoted in tokens, the units of text that Claude reads and writes.

Anthropic's content moderation cost estimate gives a worked conversion to copy. It assumes a social media platform with these numbers:

- **Volume:** 1 billion posts per month at 100 characters each, for 100B characters.
- **Input:** about 28.6B tokens, assuming 1 token per 3.5 characters.
- **Flag rate:** 3% of messages.
- **Output:** 50 tokens per flagged message, for 1.5B tokens in total.

Input is found by dividing total characters by 3.5. Output is posts times the flag rate times 50 tokens. The engineer can substitute the startup's own post count, post length and expected flag rate, then multiply by the chosen model's prices. The result is an estimate, and actual costs might differ.